**Sharing Claude artifacts beyond the organization**

Users on Claude Team and Enterprise plans have two ways to reach outsiders with an artifact: a link that works for anyone who has it, or an email invitation to a specific person. Each route has an independent switch, so an admin who wants both must enable both. The link route is governed by External sharing, and the invitation route by the setting named Email invitations outside your organization.